# Test plan: a Java wrapper for editing Claude Tag domain entries

**Scope.** The wrapper calls the Claude Tag API (beta, Claude Enterprise organizations only) to update domain entries, a Bundle's allow and block rules. An entry's `match` object holds lists such as `ports`, `methods`, and `path_patterns`, and its `action` is allow or block. The Java SDK spells the third list `pathPatterns`.

| # | Scenario | Expected result |
| --- | --- | --- |
| 1 | The entry stores `^/docs/` and `^/api/`; the update sends only `^/api/` | `^/docs/` is gone, because a sent list replaces the stored list |
| 2 | The "add pattern" helper is given `^/help/` | The helper sends all three patterns, old and new |
| 3 | Block becomes allow, with `methods` and `pathPatterns` but no `ports` | `400`, no error code |
| 4 | Allow becomes block, with none of the three lists | `400`, no error code |
| 5 | `pathPatterns` has 100 items, then 101 | Within the limit, then `400` with no code |
| 6 | One pattern is 1,024 bytes, then 1,025 | Within the limit, then `400` with no code |
| 7 | `methods` is an empty list | `400` with no code, since each list needs 1–100 items |

Cases 3 to 7 must assert that the code is absent. This separates them from the 500-entry Bundle limit, which reports `domain_limit_exceeded`.

**Reusing the plan in another SDK.** PHP also writes `pathPatterns`. C# and Go capitalize the names: `Match`, `Action`, `Ports`, `Methods`, `PathPatterns`. Ruby renames `methods` to `http_methods`, and Rust renames `match` to `request_match`.